Nadia looks after brand standards at a sportswear company. She typically sees a feature weeks after it was designed, finds that it conflicts with the guidelines, and can't tell which version of them the team had followed.

The requirements and design play in Claude Academy's AI-native SDLC playbook moves that check earlier. The organization's brand, security, compliance and UX policies are written as skills, and Claude applies them as constraints while it writes spec.md, the requirements and design spec. The live policy is read during drafting instead of a conflict being discovered in a later review.

Three things are logged in version control: the spec, the prompt that produced it and the skill versions in force. The product owner signs off on the spec and routes flagged concerns to the named policy owners, so a brand concern would reach Nadia before engineering sees the spec.